**First week on OAuth, so bear with me! Users click "Sign in with Claude," see an error screen, and our callback URL logs nothing. Where do I look?**

Look at the authorization request that your code builds. With signing in with Claude, which is in beta, a standard authorization request stops on an error page and sends no redirect to your app in two situations.

A parameter may be missing or invalid. The remedy is to fix the request in your code.

Or the request may ask for a scope (a named permission such as `email` or `profile`) that isn't allowed for your app. Either turn that scope on from the app's **Permissions** tab, or remove it from the request.

Your callback is silent because neither case redirects back to it.